While debugging a server, a hobbyist named Kofi notices long-standing Model Context Protocol (MCP) behavior that no test covers. He would like to contribute one, but he has heard of new paperwork and of possible changes to how SDKs are ranked.

SEP-2484 (created 2026-03-27, status Final) puts neither obstacle in his way. Conformance scenario contributions that cover existing spec behavior, not tied to a new SEP, remain welcome and are not required to carry a traceability file, the `sep-NNNN.yaml` file that maps a SEP's requirements to checks. SEP-2484 also leaves the tier definitions and thresholds of SEP-1730 (SDK Tiering) unchanged: Tier 1 requires a 100% pass rate and Tier 2 requires 80%. Tier assessments use pinned conformance releases, so Kofi's new checks will not retroactively affect any SDK's tier status.